Prefilling a message to steer Claude toward JSON has to go once a Claude API request carries a schema, because prefilling is incompatible with structured outputs, the feature that holds responses or tool inputs to a JSON schema. Citations are the other conflict, and that pairing produces a 400. Nothing stops the same request from using extended thinking, being streamed, having its tokens counted or being submitted through the Batches API.